# Troubleshooting: a managed MCP server is missing or sign-in fails

These entries cover `managedMcpServers`, the list of administrator-provided MCP servers in Claude Desktop on 3P.

**The server vanished after switching to the Anthropic-hosted identity.** Check whether the `oauth` object contains `"mode": "hosted"`. When that line is absent, the app interprets the object as Bring your own client, a mode that needs `clientId` next to `authorizationServer`. It finds no `clientId` and drops the entry.

**The server vanished on every operating system after an edit meant for one.** Look inside `platformOverrides`, the object with `win32`, `darwin` and `linux` blocks whose settings replace the entry's own on that system. An error in any one block removes the server everywhere, so a mistake under `linux` also affects Windows and macOS users.

**A local server is missing only on some devices.** Older app versions ignore `platformOverrides` and read the entry's own values. Those versions, and some later ones, drop a local (`stdio`) entry that has no `command` of its own. Put the Windows values in the entry itself until every device is updated.

**The sign-in callback is rejected because of its referrer.** Open the app log, which names the rejected host. Add that name to `oauth.additionalRedirectReferrerHosts`, a space-separated string of hosts accepted besides the authorization URL's host.

**Entra ID returns `AADSTS9010010`.** Entra ID rejects the OAuth `resource` parameter with this code when the server's published URL is not an Application ID URI in the tenant. Setting `oauth.omitResource` stops the parameter from being sent. For Entra ID, write `oauth.scope` in full, in the form `api://<app-id>/<scope>`. Confirm that it names this server's own app, since the scope alone now decides which API the token is for. A scope for another app is accepted, and the server then receives a token meant for that app.